**Checking what is in a skill, not how it is zipped**

Listing a ZIP file tells you only whether the archive of a custom Claude skill has the right shape. It says nothing about whether the contents of the skill, such as its `SKILL.md` file, are valid. Checking contents is a separate task with three available routes. One is asking Claude to review the skill folder against the Agent Skills specification. The other two are terminal commands that validate the skill before you upload it: `skills-ref validate` and `claude plugin validate`.